# PR Steward: questions from a new team member

**Who is `claude[bot]`, and why is it commenting on my pull request?**

On github.com, `claude[bot]` is the account of the Claude GitHub App, and PR Steward posts its comments under it. PR Steward is a Claude Code agent that works on pull requests you open, provided it's on for the repository. It pushes commits for review feedback, and it tries to fix failing checks and clear merge conflicts.

**Why was the base branch merged into my branch?**

Merging the base branch into yours is PR Steward's default response to a conflict. It can do the same when your branch has only fallen behind.

**Why did my lockfile change?**

With no other instructions, PR Steward regenerates lockfiles and generated files.

**An optional finding from Code Review was resolved, but nothing was committed. Is that a bug?**

No. PR Steward's default for Code Review's optional findings is to reply and resolve the thread. It doesn't push for those findings alone.

**How do I get different behavior?**

There are three scopes:

* On a single pull request that you opened, begin a comment with `@claude` and say what you want.
* Across all the pull requests that you open, use your settings on claude.ai to turn PR Steward off or limit it, choose what it works on, or enter instructions.
* For everyone's pull requests in a repository, save a file at `.claude/skills/steward/SKILL.md` there.